A warehouse inventory assistant built on the Claude API tracks how long its agent has shown the operator nothing. The developer's first version checked only for `text` blocks, so steps in which Claude gave a status note were miscounted as silent.

In Anthropic's beta pattern for reminding a quiet agent, two kinds of block count as speaking: a `text` block with non-empty `block.text`, and a `thinking` block with non-empty `block.thinking`. The second counts because requests use `thinking={"type": "adaptive", "display": "updates"}` with the beta `thinking-display-updates-2026-08-18`, under which such a block is a progress update. In Python:

```python
spoke = False
for block in response.content:
    match block.type:
        case "text" if block.text:
            spoke = True
        case "thinking" if block.thinking:
            spoke = True

if spoke:
    quiet_steps = reminders = 0
else:
    quiet_steps += 1
```

A speaking step resets both the silent-step count and the number of reminders sent. A silent step adds 1 to `quiet_steps`.